**The limits of Claude Tag channel instructions**

Channel instructions in Claude Tag, the rules a person writes for a channel, are guidance that Claude follows closely. They are not a hard lock. Claude reads them in every new thread and ranks them above its memory notes, but a written sentence does not enforce anything the way a setting does. For anything that must never happen, rely on a setting or an access control.